**Staying in a session when one model needs a newer Claude Code**

Switching models lets a session carry on when only the chosen model demands a newer Claude Code. Python Agent SDK applications switch with `set_model()` on `ClaudeSDKClient`. TypeScript Agent SDK applications use the `Query` object's `setModel()` method, in streaming input mode. CLI users have the `/model` command. This workaround applies to the per-model form of the `claude_code_version_too_old` error, which reads like `Claude Code 2.1.219 does not support this model; version 2.1.255 or newer is required`. The organization-wide form of the error calls for an update before continuing.